**Q: Does `/resume` work in Claude Code on the web?**

No. `/resume` runs only in the terminal interface, and commands of that kind are unavailable in Claude Code cloud sessions, which are sessions running on cloud infrastructure that you can start from claude.ai/code, the mobile app, the Desktop app, or `claude --cloud`. What cloud sessions do support are the built-in commands whose output is text. A useful test is to ask whether a command needs the terminal UI to function. If it does, as `/resume` does, it won't run in the cloud. Commands that show a picker or panel in the terminal form a separate group: they behave differently in a cloud session.